An office manager reading a spending report finds a row with no name and no email address, and asks whether that person's account is gone.

In the `anthropic_beta_effective_spend_limits` data source of the Anthropic Terraform provider (public beta), `items.actor` has two nested attributes. `scoped_api_key_actor` contains `scoped_api_key_id`. `user_actor` contains `deleted`, `email_address`, `name` and `user_id`, the user's tagged ID.

Blank fields alone do not settle the question. `email_address` and `name` (the current display name) are null when the account is unavailable or has been deleted, and `name` is also null when no name is set. The boolean `deleted` is the direct answer, because it is true only when the underlying account has been deleted. The manager checks that flag instead of guessing from the nulls.